**The "Get more usage" link in Claude Code's IDE panels**

"Get more usage" is a link that Claude Code 2.1.301 (October 15, 2026) added to the usage-limit banner. It was added for the Pro and Max plans. The places where it shows are the Claude Code panels in VS Code and in JetBrains.